During review of a Go service that writes real-estate listing blurbs, a lead notices that it runs on a previous-generation Claude model. The author explains that it was the newest one the library had a named value for, so he assumed nothing newer was usable.

His assumption was wrong. The Claude API Go SDK ships typed `anthropic.ModelClaude*` constants, but they lag model launches, and a given SDK release may have constants only for previous-generation models. Having a typed constant is no reason to pick a model. The plain string id works for every model on every SDK version, so the service can switch to Claude Opus 5.6, the recommended default, by writing `Model: "claude-opus-5-6"`. Anyone who still wants a constant for a current model should check the SDK release notes before assuming that one exists.